List released workspaces by timeout is a Zoom Workspaces endpoint whose OAuth scope comes from Zoom Rooms: `zoom_rooms:read:list_release_infos:admin`, rather than a string starting with `workspace:`. The Zoom plugin's granular-scopes reference in Anthropic's knowledge-work-plugins repository gives the calendar endpoints ordinary `workspace:` scopes. Get Workspace Calendar Free/Busy Event takes `workspace:read:workspace:admin`, and Set Workspace Calendar Free/Busy Event takes `workspace:write:workspace:admin`.